Diego's content filter in an LLM gateway scans only the newest message of each request from Claude Desktop on 3P. In testing, it blocks a message, the tester types "never mind", and the next request goes through to the provider with the blocked text still inside it.

The filter needs a wider view. When a gateway answers `400` with the content policy code `dlp_request_denied` in `error.details.error_code`, the session doesn't send the refused request again. The refused message stays in the conversation, however, and each later request carries it until the user does one of these things:

* edits the message in the Claude tab
* selects **Rewind** in Code
* starts a new task or session

Diego changes the gateway to check the whole conversation in each request, so that the earlier text is caught for as long as it remains.